Before writing an Etsy listing, or without planning to write one, a seller may simply want keyword and tag ideas for a product. The Keyword Research for Etsy plugin for Claude has a skill for this stage of research, and its listing attaches one condition: figures for estimated searches and competing listings accompany the ideas when the seller is signed in. That skill is named find-keywords.